**I have a Rust Bedrock client. How does my prompt string become a request?**

*Which module holds the Bedrock pieces, and what types wrap the text?*

Bedrock support in the Anthropic Rust SDK sits in `anthropic::platforms::bedrock`, and the message types come from `anthropic::types::messages`. Wrap the text with `MessageParam::user`, hand it to the `MessageCreateParams` builder, and await the call inside a Tokio async function:

```rust
use anthropic::{
    platforms::bedrock,
    types::messages::{MessageCreateParams, MessageParam},
};

#[tokio::main]
async fn main() -> anthropic::Result<()> {
    let client = bedrock::ClientBuilder::from_env()
        .region("us-west-2")
        .default_header("anthropic-version", "bedrock-2023-05-31")
        .build()?;

    let model = "us.anthropic.claude-opus-4-6-v1";
    let question = MessageParam::user("Hello, world");
    let params = MessageCreateParams::builder()
        .model(model)
        .max_tokens(256)
        .messages([question])
        .build();
    let message = client.messages().create(params).await?;
    Ok(())
}
```

`.messages(...)` takes an array here, even for a single turn. Keep the `default_header` line, which is required for Claude models numbered 4.6 or lower, including Claude Opus 4.6.